**True or false: four claims about MCP tunnels in Claude Enterprise**

An MCP tunnel connects claude.ai to a Model Context Protocol (MCP) server in a private network. Decide on each claim before reading the answer.

**1. "One tunnel created in claude.ai also covers our Claude Managed Agents workloads."**
False. The Claude Enterprise tunnel makes the private server available as a custom connector for members in claude.ai. Claude Managed Agents and the Messages API need their own MCP tunnel on Claude Platform.

**2. "Since the tunnel belongs to our organization, the server behind it needs no login."**
False, although the premise holds. A tunnel does serve only the organization that created it. It performs no authentication of callers, though, so every MCP server should require OAuth. A private authorization server is no obstacle, because OAuth sign-in can run through the tunnel too.

**3. "When the engineer who deployed the tunnel leaves, their tokens keep working."**
True. Neither the creator's departure nor the deployer's invalidates a token. Replace each connect token (the token that the tunnel client uses to connect to Anthropic) that the person handled. For a setup token, which adds a certificate authority (CA) to the tunnel, have an Owner revoke it, and afterwards check the tunnel's CAs. An Owner is a member with the Owner or Primary Owner role.

**4. "A slow tool always runs to completion, so repeating it is not a concern."**
False. Calls through the tunnel can be interrupted, so long-running tools should be built to be safe to repeat.